Priya, a backend engineer, built an agent that spent a long run studying a codebase. She now wants to test a second idea from that same starting point, but she worries that new prompts will muddy the first conversation for good.

The Claude Agent SDK handles this with forking. A session is the conversation history the SDK builds up while an agent works: prompts, tool calls, tool results and responses. Forking makes a new session whose history begins as a copy of the original's and then goes its own way. The fork receives a session ID of its own, and the original keeps both its ID and its history exactly as they were.

Priya ends up with two independent sessions. She stores both IDs and can pass either one to the `resume` option later, continuing each conversation separately.